An `mcp_tool_listing` block is content that multi-turn code must keep but may have to step over. It occurs in assistant messages under beta `mcp-client-2026-09-15`, which pins a remote server's tool list for Claude's MCP connector on the Claude API and Claude Models on Google Cloud (Anthropic managed). Each assistant message goes back unchanged with these blocks included, while code that reads `content[0]` must skip them. In Python:

```python
messages.append({"role": "assistant", "content": response.content})
readable = [b for b in response.content if b.type != "mcp_tool_listing"]
```